**Requiring a prompt before sandboxed commands open a path**

Some paths can be kept closed to sandboxed commands in Claude Code until the user approves them. The approval is given on a prompt, and before it is given the sandboxed command is unable to open the path. The paths treated this way are the ones listed in a setting introduced in Claude Code 2.1.354, named `sandbox.filesystem.ask`.